AgentMail's connector for Claude handles email attachments with a single tool, `get_attachment`, which retrieves an attachment by its ID. The connector also performs text extraction for two file formats, PDF and DOCX, so an agent can obtain the text contained in those documents. Attachments are one of the six capability groups that AgentMail exposes over MCP.